A bootcamp graduate in her first job gets security warnings that name a rule and a line number and nothing else. She can't tell what is wrong or how to repair it. Her team lead, meanwhile, wants checks that reflect the company's own rules.

Both needs appear among the benefits over traditional SAST (static application security testing) that the README of anthropics/claude-code-security-review lists for the Claude Code Security Reviewer, a GitHub Action that has Claude review pull requests for vulnerabilities.

For the new developer, the README names "Detailed Explanations": the tool gives clear explanations of why something is a vulnerability and how to fix it. For the lead, it names "Adaptive Learning", which it describes as the ability to be customized with organization-specific security requirements. In the README's wording, then, "Adaptive Learning" refers to customization by the team using the tool.